**Command + Hook Integration scenario**

Command + Hook Integration is the first integration scenario in the testing-strategies reference of the command-development skill (plugin-dev plugin). The setup pairs a Claude Code slash command, `.claude/commands/risky-operation.md`, with a PreToolUse hook that validates the operation. The tester invokes the command and verifies that the hook executes and performs its validation before the command completes.

```bash
# Command: .claude/commands/risky-operation.md
# Hook: PreToolUse that validates the operation

> /risky-operation
# Verify: Hook executes and validates before command completes
```